A ham radio operator has built a logging tool where people type commands at a prompt. Most users will never open its code, so he asks how to tell them about its terms.

The appendix to the GNU General Public License version 3 (GPLv3) advises that a program doing terminal interaction output a short notice like this when it starts in an interactive mode:

```
<program> Copyright (C) <year> <name of author>
This program comes with ABSOLUTELY NO WARRANTY; for details type 'show w'. This is free software, and you are welcome to redistribute it under certain conditions; type 'show c' for details.
```

The commands 'show w' and 'show c' are hypothetical and should show the appropriate parts of the license. His own commands might differ, and a GUI (graphical) interface would use an "about box." Anthropic's anthropics/skills GitHub repository reproduces this appendix in THIRD_PARTY_NOTICES.md for FFmpeg 7.0.2.